Trusted issuers in Enterprise Managed Auth are held per customer workspace, where a workspace is the customer's tenant in the connector developer's product. Each workspace trusts one or more issuers of identity assertions, the signed JWTs that Claude presents. An issuer is one of two kinds: identity provider-issued or Claude-issued. The token format is the same for both kinds, and so is the exchange at the token endpoint. The feature is available on Claude Team and Enterprise plans.